Luis writes a shift-planning script whose answers run only a few paragraphs. He has always sized the output limit to the length of the visible answer, and he is about to do the same for a hard scheduling request to Claude Sonnet 5.5.

That sizing leaves something out. With extended thinking, where Claude reasons in `thinking` blocks before its final response, the thinking tokens count toward `max_tokens`. The limit has to cover both the reasoning and the answer, so a request should leave headroom. The Claude Cookbook extended thinking examples on Claude Sonnet 5.5 set `max_tokens=16000`. In the Anthropic Python SDK:

```python
response = client.messages.create(
    model="claude-sonnet-5-5",
    max_tokens=16000,  # thinking tokens count toward max_tokens
    thinking={"type": "adaptive", "display": "summarized"},
    output_config={"effort": "xhigh"},
    messages=[{"role": "user", "content": shift_problem}],
)
```

Adaptive thinking is the default on Claude Sonnet 5.5, so Luis should leave this headroom even when he omits `thinking`.